Not every host gives an MCP-app widget its style tokens, so a declaration like the one below carries a hex fallback that applies when the token is missing:

```css
--line: var(--color-border-default, #e3e6ea);
```

Where the host does supply them, its `--color-*`, `--font-*` and `--border-radius-*` tokens are written onto the widget's `:root` element, and the widget's CSS picks them up from there. The ext-apps function that performs this write, as described in the `build-mcp-app` skill of Anthropic's mcp-server-dev plugin, is `applyHostStyleVariables`.